**A system prompt value that changes per user, machine and checkout**

Two developers who clone a repository to different places on disk get different system prompts by default from the Claude Agent SDK when they use the `claude_code` preset (the system prompt of the Claude Code CLI). So does one developer who keeps two checkouts or works on two machines. The text that varies is an absolute path beneath `~/.claude/projects/` whose name comes from the repository's path on disk. That path is the default auto memory location, and the preset embeds it in the system prompt.